**Reviewing a pull request that calls `sessions.delete` on Claude Managed Agents. What exactly does that wipe out?**

Three things go, permanently: the session's record, its events, and its associated sandbox. Files the session produced are erased with its filesystem. The Python SDK call for Claude Managed Agents (beta) is:

```python
client.beta.sessions.delete(session.id)
```

Check that the code handles a `running` session, which cannot be deleted. The required sequence is a `user.interrupt` event sent by itself, a wait until the status is `idle`, and then the delete. An open workflow run can still make the delete return a 400 error on an `idle` session. If the author wants the history kept, `client.beta.sessions.archive(session.id)` is the call that preserves it.